A developer at a logistics company maintains a freight-tracking backend written in Java. She wants Claude to answer dispatchers' questions and look up shipments along the way, and she has seen colleagues in other teams talk about the Agent SDK. Before planning the work, she asks whether she can use it from her Java service.

She cannot yet: the Agent SDK is not yet available for Java. What the Anthropic Java SDK does offer is the Claude API itself, plus tool use with annotated classes, which is in beta. Tool use means letting Claude call functions that the application supplies, such as her shipment lookup.

Her plan therefore rests on the Java SDK's Claude API support, with the annotated-class style of tool use as a beta option. Any design that assumes a Java Agent SDK has to be set aside for now.